An operations agent for a bike-rental company calls tools that create bookings and mark bikes as out of service. Its developer wants to check that repeated prompts to the Claude API are being reused, and he plans to fire the same test request twice at the live system, assuming that a check changes nothing.

That check is a prompt-cache probe: a scratch script that sends one representative request twice, byte-identical, and fails if the second request's `cache_read_input_tokens` is zero. It has two costs to plan for. First, it spends real tokens, so it should run only with approval for that spend. Second, it may execute the project's tools. In this agent, that could mean test bookings in the real schedule.

When the request's tools mutate state, the probe should be pointed at a scratch environment. The developer connects the booking and maintenance tools to a throwaway copy of the data before running it.